**Why tool inputs and outputs deserve attention in Claude**

Watching what goes into a connector's tools and what comes back is a defense against a malicious MCP (Model Context Protocol) server. Such a server, added to Claude as a custom connector, may hide instructions aimed at getting Claude to do something the user never intended. Protections built into Claude try to block this, yet user attention remains important, as does connecting to trusted servers only. The attack is called prompt injection.